**Q: Zoom Phone reports: what's available by API?**

Four operations sit under the Reports tag of the Zoom Phone API, and every one is a GET. The partner-built Zoom plugin for Claude gives them as:

```
GET /phone/reports/call_charges    GetCallChargesUsageReport
GET /phone/reports/fax_charges     Getfaxchargesusagereport
GET /phone/reports/sms_charges     GetSMSChargesUsageReport
GET /phone/reports/operationlogs   getPSOperationLogs
```

Three are charges usage reports: one for calls, one for fax, and one for SMS/MMS, which the `sms_charges` path covers together. The fourth returns the operation logs report. Spelling matters here, because `operationlogs` has no underscore while the three charges paths do, and the fax operation ID `Getfaxchargesusagereport` is lowercase after its first letter.